**Q: My guess is that Azure-hosted Foundry carries the newest Opus for on-demand compaction and only drops the old ones. Have I got that right?**

Only partly, because the newest Opus is missing as well. On Microsoft Foundry (hosted on Azure), three Opus models have on-demand compaction, the beta where a Messages API request with the `compaction` parameter returns a conversation summary: Claude Opus 5.5, Claude Opus 5 and Claude Opus 4.8. Claude Opus 5.6 is not among them. Microsoft Foundry (hosted on Anthropic) lists six Opus models: those same three, plus Claude Opus 5.6, Claude Opus 4.7 and Claude Opus 4.6. The Azure-hosted list thus lacks one version above its range and two below it. The `compact-2026-09-04` beta header is required with any of them.